**`@mcp.tool(...)` in the Python MCP SDK**

`@mcp.tool(...)` defines a tool on an `MCPServer` instance named `mcp` in the Python SDK for the Model Context Protocol (MCP), version 2.4.0 or higher. A tool is a function that the LLM can call. The decorator sits above an async function and can take a `title` and `annotations`, which are hints to the host about how the tool behaves. In the weather server tutorial, `WEATHER_TOOL_ANNOTATIONS` is a `ToolAnnotations` object shared by both tools.

```python
mcp = MCPServer("weather", version="1.0.0", subscriptions=False)

@mcp.tool(title="Get Weather Alerts", annotations=WEATHER_TOOL_ANNOTATIONS)
async def get_alerts(
    state: Annotated[str, Field(min_length=2, max_length=2, description="Two-letter US state code (e.g. CA, NY)")],
) -> Annotated[CallToolResult, Alerts]:
    """Get weather alerts for a US state."""
    ...
```